# The create-viz Skill and Its Workflow

The Data Analyst plugin in Anthropic's knowledge-work-plugins GitHub repository includes a skill called create-viz, which produces publication-quality data visualizations with Python. It is intended for four situations: turning query results or a DataFrame (the table object of the pandas library) into a chart, picking the right chart type for a trend or comparison, making a plot for a report or presentation, and building an interactive chart with hover and zoom.

The skill organizes the work into six steps. Claude is told first to understand the request, which means identifying the data source, the chart type, the purpose and the audience. The remaining steps are to get the data, select a chart type, generate the visualization, apply design best practices, and save and present the result.

The second step depends on where the data lives. If a data warehouse is connected and the data needs querying, the skill directs Claude to write and execute the query and load the results into a pandas DataFrame. Pasted or uploaded data is parsed into a DataFrame and cleaned as needed, with type conversions and null handling. Data from an earlier analysis in the same conversation is referenced as it stands.

The sixth step has four parts. The skill has Claude save the chart as a PNG file with a descriptive name in the current directory, display it, and hand over the code so the user can modify it. It also calls for suggesting variations, such as another chart type, a different grouping or a zoomed time range.